`claudeMdExcludes` is the Claude Code setting that skips CLAUDE.md instruction files, by path or glob pattern, so they never load. It suits packages you never work in. Patterns are matched against absolute file paths, so a relative-style pattern starts with `**/`:

```json
{
  "claudeMdExcludes": [
    "**/packages/web/CLAUDE.md"
  ]
}
```

`Read` deny rules, which go in `permissions.deny`, do a different job: they block Claude from opening build output, generated code, and vendored dependencies.